# Three tickets that said "force the tool", triaged for Claude Sonnet 5.6

A billing team uses the Messages API with Claude Sonnet 5.6, one of the models that return a 400 error when `tool_choice` forces a tool call with type `any` or `tool`. Three tickets asked for forcing. All three were resolved with `tool_choice` at `{"type": "auto"}`, which every Claude model accepts. That setting lets Claude think or explain before a call, and it also permits a reply with no call.

**Ticket 1: "Order questions should go to `get_order_info`."** The goal is a call to one specific tool. The resolution was to ask for it in the `user` message: `Where is my order? Use the get_order_info tool in your response.` Claude Sonnet 5.6 might answer without the tool anyway, so the handler checks for a `tool_use` block, the part of the response that carries a call.

**Ticket 2: "`create_invoice` arguments must fit the schema."** This ticket concerns the inputs of a call. Strict tool use covers it and is turned on with `strict: true` in the tool definition:

```python
tool = {
    "name": "create_invoice",
    "description": "Create an invoice for an existing order",
    "strict": True,
    "input_schema": {
        "type": "object",
        "properties": {"order_id": {"type": "string"}},
        "required": ["order_id"],
    },
}
```

With `auto` still set, Claude Sonnet 5.6 continues to decide whether a call happens.

**Ticket 3: "The nightly summary must be JSON with the same fields."** The developer had planned a placeholder tool only to receive its arguments. What the job needs is a response in a fixed JSON shape, and the feature for that is structured outputs.